`/report/activities`, `/report/operationlogs`, `/report/meeting_activities` and `/report/remote_support` are GET endpoints for activity and log reports in the Zoom Meetings API. The first gets the sign-in/sign-out activity report, the second the operation logs report, the third a meeting activities report and the fourth the remote support report. The Zoom plugin's Meetings reference in anthropics/knowledge-work-plugins gives their operation IDs, whose capitalization varies.

```text
GET /report/activities          reportSignInSignOutActivities
GET /report/operationlogs       reportOperationLogs
GET /report/meeting_activities  reportMeetingactivitylogs
GET /report/remote_support      Getremotesupportreport
```